Zero data retention, abbreviated ZDR, is a data handling category for which a Claude Platform feature can be eligible or not eligible. The beta agent product served through `/v1/agents`, `/v1/sessions` and `/v1/environments` has the status "Not eligible", and the only carve-out covers its self-hosted variant under Legacy ZDR. That product is Claude Managed Agents, so any use of it outside the self-hosted, Legacy ZDR case falls outside ZDR.